**Our automation's token has the `org:admin` scope, so doesn't that automatically give the service account full admin power?**

The scope alone does not. For Claude API service accounts (the named workload identities that federation rules target), a token with `org:admin` scope can do only what the service account's roles allow. The roles set the ceiling, whatever the scope's name suggests. The org-level role comes from `organization_role`, which is either `developer` or `admin` and defaults to `developer` when you create the account with the beta endpoint `POST /v1/organizations/service_accounts`. An account created with no role specified is therefore a developer account, and its `org:admin`-scoped token is held to what that account's roles permit.